Before an attorney signs off on a proposed trademark, a first pass can gather a list of knockout hits, an analysis of the likelihood-of-confusion factors, and flags that the attorney should review. That package is deliberately not a go/no-go answer. In Anthropic's claude-for-legal repository, the IP Counsel Plugin (`ip-legal`) produces it through its clearance skill, which runs the knockout search and confusion review when given a quoted mark, as in `/ip-legal:clearance "APEXLEAF"`.